**Can I get Claude to reason first and still begin its answer with my fixed opener?** *My plan on Claude Opus 4.5 is extended thinking plus a last `assistant` message saying "Verdict:". The call returned fine, so I guess it works?*

It succeeds, but without the reasoning you wanted. That last `assistant` message is a prefill. On Claude 4.5 and earlier models, a request that has a prefill and also sets `thinking.type` to `enabled` causes no error. The Claude API treats thinking as off instead, and the response contains no `thinking` block. Look at the block types in `content` and you'll see that it's missing.

If thinking matters more, remove the prefill, end `messages` with a `user` message, and describe the opener in the system prompt. That instruction doesn't guarantee the start, so check the text in code.